**Planning a runbook to retire an Amazon S3 bucket from EFS. I assumed step one is deleting the IAM roles so Anthropic stops writing. Correct?**

No, the roles go last. With Enterprise Frontier Safeguards (EFS, in beta) and customer-owned storage on Amazon S3, the Admin API sequence runs like this:

1. Detach the bucket from every workspace that uses it.
2. Keep the bucket in place while it drains.
3. Delete its External Storage, which is Anthropic's record of the bucket.
4. Remove Anthropic's access by removing the bucket's IAM roles.

A detach doesn't take effect right away, and Anthropic's access has to stay until the External Storage delete finishes. If you can't delete the External Storage, talk to your Anthropic account team before you do step 4.